**Q: Our analysts do plenty of calls with industry experts, and we end up with a stack of transcripts. Does Anthropic describe any role for Claude there?**

It does. In Anthropic's guide "The AI investment firm", Claude goes through expert-call transcripts and flags possible material nonpublic information, abbreviated MNPI. What Claude marks is possible MNPI, and the flags go to the compliance officer to review. The guide presents this alongside its surveillance-alert use case, where Claude drafts a recommendation to close or escalate each alert and the compliance officer makes the call. Reviewing expert-call transcripts is one of five tasks the guide lists for middle-office compliance teams working with Claude.